**Q: I'm brand new to the Claude API. What are the current models, and do they all accept images, or is that limited to the expensive ones?**

The latest Claude lineup has four models: Claude Fable 5.2, Claude Opus 5.6, Claude Sonnet 5.6 and Claude Haiku 5.5. Image input is not reserved for the top of the range. All four accept both text and images as input and produce text as output. They also share multilingual capabilities and tool use. Because that baseline is common to the lineup, needing to read a screenshot or call a tool doesn't narrow your choice among these four. You decide between them on other grounds, such as price, latency and the kind of work each is built for.